A procurement lawyer has a draft AI policy and three concerns: whether it holds up against a particular regulation, how staff will learn it, and whether the company's suppliers match it. The policy-starter skill hands these off to three other skills in the ai-governance-legal plugin of Anthropic's claude-for-legal repository, and the timing differs.

Before adoption, pair the draft with `/ai-governance-legal:reg-gap-analysis` to test it against a specific regulation or guidance.

Once the policy is adopted, `/ai-governance-legal:aia-generation` can be used to produce per-use-case training notes. Also after adoption, `/ai-governance-legal:vendor-ai-review` should be run against the vendors the policy references, to check their conformance.

So the regulation check applies to the draft, and the training and vendor steps wait for the adopted policy.